**Platform clients and credentials in the Claude SDKs**

A platform client, the client for a cloud platform in a Claude SDK, never sends a first-party credential to the platform's host. The first-party credentials named are `ANTHROPIC_API_KEY`, `ANTHROPIC_AUTH_TOKEN` and a profile. A resource that the platform doesn't serve is left off the client's type, or fails with an error that says so. Both rules are shared by the Claude SDKs and appear in the anthropic-sdk-rust CLAUDE.md.